Whether a Slack channel's sessions and memory survive its exit from a Terraform configuration depends on which exit you choose. If the aim is to erase the channel from Claude Tag, along with its settings, sessions, memory, and other Claude Tag data, destroy its `anthropic_beta_claude_tag_slack_channel` resource, knowing there is no undo. If the aim is only to stop Terraform from managing the channel and leave it set up in Claude Tag, use a `removed` block that sets `destroy = false`. The Claude Tag API behind these resources is in beta and limited to Claude Enterprise organizations.